# Troubleshooting: Claude is missing from an incident channel (Claude Tag on-call)

This entry applies to Claude Tag on-call on the Team and Enterprise plans when a channel-name prefix, such as `incident-`, is set so that Claude joins matching Slack channels automatically.

**The channel is private or shared with another organization.** A prefix never brings Claude into either kind. Automatic joining covers public channels at the moment they are created with a matching name or renamed to one. For a private channel, type `/invite @Claude` in that channel in Slack.

**The channel existed before the prefix did.** Claude joins matching public channels that already exist when an Owner adds the prefix at `claude.ai/oncall`, and it joins at most 20 of them. For a matching channel that was left out, `/invite @Claude` adds Claude.

**The prefix wasn't accepted.** Matching is literal, so wildcards are not allowed. A valid prefix is 3 to 79 characters long, begins with a letter or number, and uses only lowercase letters, numbers, hyphens, periods, and underscores.

**Claude is in the channel but lacks the on-call's tools.** By default, a matching channel receives the on-call's connections, repositories, and skills once Claude is a member. That default has two conditions: the channel has no guests, and it isn't shared with another workspace or organization. Check both.

**Claude does nothing in the channel.** Find out whether your organization has turned the channel off or blocked it by name, because Claude doesn't work in such channels.